Your company CA (certificate authority) must stay out of a Claude Enterprise MCP tunnel deployment, even when you pick the certificate option called "Your own CA". That option places the CA key in the deployment, where it's readable by anyone who can read the namespace's Secrets on Kubernetes or the `data/` directory on Docker Compose. Generate a new CA in a new, empty directory instead, and use it for this one tunnel and nothing else.